A theater box-office agent can refund tickets through a tool. Nervous that shrinking a long chat might set off a refund, its developer plans to strip the tool list and the system prompt from that one request.

Both should stay. For on-demand compaction, the Claude API beta requested with `"compaction": {"type": "summarize"}` and the `compact-2026-09-04` header, the request should carry the same system prompt and tools as the rest of the conversation. The summarization call reads the tool definitions, yet it never runs a tool, so no refund is triggered by it.

Removing them has a cost: on a model with preserved thinking, a mismatch invalidates the thinking in any turns the application keeps. One related check applies before sending. If the last `assistant` turn ends in a tool call, its tool results must be sent first, or the API rejects the request.